**Decision Guide: Plugin or Cookbook for Claude's Finance Agent Templates**

Anthropic announced ten ready-to-run agent templates for financial services in the Claude changelog on May 5, 2026. They give firms a working agent as a starting point for work that Anthropic describes as some of the most time-consuming in the field. Every one of the ten comes in two forms, so a firm chooses how to run a template separately from which template it needs.

| Form | Runs with | Condition |
|---|---|---|
| Plugin | Claude Cowork and Claude Code | Available on all paid plans |
| Cookbook | Claude Managed Agents | For firms that want to run the agent programmatically |

**Choose the plugin if** the team works in Claude Cowork or Claude Code and has a paid plan. Anthropic states that the plugins come on all paid plans, so the offer is not tied to one particular paid tier.

**Choose the cookbook if** the firm wants to run the agent programmatically, meaning from code. The cookbook is the version of the template prepared for Claude Managed Agents.

**Coverage does not decide the matter.** Because each template is offered both as a plugin and as a cookbook, picking one form does not narrow the selection. All ten can be had for Claude Cowork and Claude Code, and all ten can be had for Claude Managed Agents.

**Where to look.** Anthropic directs firms to the financial services marketplace, which is where the ten templates are found.